**Plugin id (`plugin@marketplace`)**

A plugin id in Claude Code joins a plugin's name and its marketplace's name with `@`. Both parts follow the same rule: only the letters a-z and A-Z, digits, `.`, `_` and `-` are allowed, and the first character must be a letter or digit. When a part breaks the rule, Claude Code cannot install the plugin. `claude plugin validate` reports an Error that ends with `Change the marketplace's "name".` or `Change this entry's "name".`, depending on which `name` in `marketplace.json` is at fault.

```text
my-plugin@my-marketplace
```